Writing setup notes for the next volunteer, the developer of an animal-shelter adoption site lists three moments from registering for Claude through AWS that made him think he'd broken something: a page that seemed stuck, a wrong-account warning, and a flash of an error.

None of them blocks Claude Platform on AWS sign-up. The page shows a static **Sign-up in progress** banner with no progress bar while AWS provisions the account, which takes a few minutes. He stays on the page until it redirects. If the emailed setup link leads to "Signed in as a different account", clicking **Log out and continue** reauthenticates him with the email address he entered. A "Not found" message might appear briefly during the sign-in redirect, and it can be dismissed.